**Comparing different retrieval methods with one scoring routine in the Claude Cookbook**

To compare retrieval methods in a retrieval augmented generation (RAG) system, it helps to score them all with identical code. The Claude Cookbook RAG guide does this in Python by handing the method to the evaluator as an argument. A method qualifies if it accepts a question and a database and returns two values, with the retrieved chunks first; the evaluator invokes it once per evaluation item as `retrieved_chunks, _ = retrieval_function(item["question"], db)`. That evaluator is `evaluate_retrieval`, shown here scoring the guide's basic method, `retrieve_base`:

```python
avg_precision, avg_recall, avg_mrr, f1, precisions, recalls, mrrs = evaluate_retrieval(
    retrieve_base, eval_data, db
)
```